The new release's configuration files need a saved copy before you roll back self-hosted Claude Managed Agents, whether you redeploy or restore. On Kubernetes these are the new release's values files. On Docker Compose they are `.env` and `compose.config.yaml` in the new Compose directory. Running the upgrade again later overwrites them, and the two Compose files might contain a secret that exists nowhere else.